A development director can upload last year's gift spreadsheet and ask which lapsed donors to call first, and a program lead can paste survey responses to find the themes. Typed or pasted text and uploaded spreadsheets, PDFs and documents are two ways data reaches Claude on Team and Enterprise plans. The third way, reading from tools such as Microsoft 365 or Google Drive, works only when connectors are switched on. Even then, Claude retrieves just what bears on the request, and unconnected tools stay out of its reach.